**The /start skill**

`/start` is a skill in the Productivity plugin for Claude Cowork. When it runs, it reads three kinds of sources: the user's calendar, their inbox and their channels. From those it writes a start-of-day briefing that fits on one page. It is the morning half of the "Daily bookends" routine from Claude Academy, in which the same plugin's `/update` skill handles the evening wrap.